Two kinds of workspace scoping let an admin token call the endpoints for organization webhooks in a Claude Console organization: a tie to the default workspace, or no tie to any workspace. Carrying the right scope is therefore only half of the requirement. When preparing a credential for those endpoints, check both properties: that it is a token with the `org:admin` scope, and that its workspace is the default one or none.